**Is handling `create` and `view` enough for the memory tool?**

I've written save and read for my Claude agent and figured that covers memory.

**Answer:** It doesn't. Claude can send six commands through the Claude API memory tool, and your code needs to carry out each one. Besides `create`, which saves a note, the other five are:

- `view` returns the list of files in a folder, or the text of one file.
- `str_replace` replaces some text in a file.
- `insert` inserts text at a given line of a file.
- `delete` deletes a file or folder.
- `rename` renames or moves a file or folder.

Your `view` has to handle folders as well as single files. Check the path in every command before acting, including both paths of a `rename`.